Anthropic's 2026 Agentic Coding Trends Report ends its priorities for the year ahead by naming what it considers the key to success with agentic coding, the practice of orchestrating AI agents that write code. Organizations need to understand, it says, that the goal isn't to remove humans from the loop. The goal the report states instead is to make human expertise count where it matters most.